An engineer on a freight-tracking product needed some optional extras for calling Claude from Java. She swapped the main library in her Gradle build for the extra one, assuming it was a replacement, and now wonders where `AnthropicOkHttpClient` is supposed to come from.

In the Anthropic Java SDK, cloud platform integrations and the client-side MCP helpers ship as separate add-on artifacts, each with its own dependency entry. An add-on is installed alongside `anthropic-java`, because `anthropic-java` is what provides `AnthropicOkHttpClient`. The two entries must carry the same version. For the MCP helpers, the corrected build holds both lines:

```kotlin
implementation("com.anthropic:anthropic-java:3.27.0")
implementation("com.anthropic:anthropic-java-mcp:3.27.0")
```

If the freight product needs a cloud platform integration instead, she keeps the first line and replaces `anthropic-java-mcp` with that add-on's artifact name, still matching the version number.